# Timeline of a save in `/pre-meeting`

The `/pre-meeting` skill of Anthropic's Claude for Financial Advisors plugin runs risk analytics on a portfolio saved to a platform such as BlackRock Advisor Center. When a new one is needed, events follow this order.

**Earlier in the conversation.** Agreement may already exist, provided it is in the advisor's own words in this conversation. It can come from `/portfolio-rebalance-review`, where accepting the current-against-proposed comparison counts, or from an unprompted remark like "save whatever Advisor Center needs".

**After the lookups return.** Without such agreement, the skill holds its request until the saved-portfolio listing and the security search are both back, which is as late as possible before the write. Outstanding questions, such as a proxy or exclusion, share the message, and the save request closes it so that "yes" is unambiguous. Where the advisor is being asked which saved portfolio to use, the new-save option in that question does the asking. Claude's turn then ends.

**The advisor replies.** A yes, or picking the new-save option, is agreement. So is a yes tied to something Claude can do, such as excluding a position, and the save then carries that condition. A yes that depends on deleting the portfolio afterwards is not agreement, because Claude can't meet it.

**After the close.** An advisor who withheld agreement can still reverse course. Saying yes or asking for the analytics at this point counts, as the closing message has explained that they need a save. The portfolio is saved, the analytics run, and the results are added to the existing prep file.

**A second run that day.** The skill states that names must be unique among saved portfolios and households, compared trimmed and case-sensitively. The new save gets a short distinguishing suffix, and the first is not overwritten.